**Q: I'm new to this. Claude Code can't connect to a hosted MCP server, and I can't tell whether my computer can even reach it. How do I test that? I'm on Windows, if it matters.**

Send a request to the server's URL with `curl -I` from a terminal. For Sentry's HTTP MCP server, the check is:

```bash
curl -I https://mcp.sentry.dev/mcp
```

Replace the URL with the one you configured for your server.

Windows matters if you use PowerShell. There, `curl` is an alias for `Invoke-WebRequest`, so type `curl.exe` to run the real curl binary:

```powershell
curl.exe -I https://mcp.sentry.dev/mcp
```

A `401`, `403`, `404` or `405` reply shows that the server is up. If nothing comes back, check the URL and your network.